**Three kinds of answer from the Common Room contact-research skill**

The contact-research skill in the partner-built Common Room plugin (anthropics/knowledge-work-plugins) directs Claude toward one of three outputs, depending on what the lookup finds. Two terms matter here. Spark is Common Room research on a contact, read from the `sparkSummary` property. Prospector is where the skill has Claude search for people who are not in the user's workspace.

| | Contact with data | Contact with sparse data | Person found only in Prospector |
|---|---|---|---|
| Situation | Common Room returns data on the contact | For example only name, title, email and tags, with `sparkSummary` null | Not in Common Room, but Prospector has a match |
| Format | The profile template, keeping only the parts that have returned data and omitting the rest | The template is not filled in | A short output headed "[Name] — Prospector (not in your workspace)" |
| Content | Whatever parts the data supports | What was returned, a list of what is missing, and any web findings on the person's name and company | The person's role and company, plus the company's employees, sub-industry, technologies and location, limited to fields returned |

The second and third outputs share a restriction. The skill says that conversation starters, persona inferences and engagement assessments need real signals, so Claude is told to produce none of them from sparse data or from Prospector results.

The Prospector output closes with an offer to write: "Want me to save [Name] as a contact in Common Room?" If the user says yes, the instruction is to call `commonroom_create_object` and pass `prospectorContactId`.